Priya, a freelance developer, has been asked to put live video meetings on a tutoring website. She found two code samples online, pasted pieces of both into one file, and nothing works together.

The zoom-meeting-sdk-web skill, part of the partner-built Zoom plugin in the anthropics/knowledge-work-plugins GitHub repository, flags this as a critical difference. The Zoom Meeting SDK for Web offers two integration options, Client View and Component View, and the skill warns that they are two completely different APIs with different patterns. Client View works through `ZoomMtg` with callbacks; Component View works through `ZoomMtgEmbedded.createClient()` with Promises. They also differ in import path, CDN script, event methods and even the spelling of the password parameter. Priya's fix is to pick one view and take every snippet from that view only.